The reg-change-monitor agent in Anthropic's regulatory-legal plugin (claude-for-legal repository) integrates with the gap-surfacer skill, which tracks open compliance gaps. The agent's digest includes the gap count and the age of the oldest open gap, and anything overdue goes at the top. It also runs the due-date reminder check and sends any outstanding Slack notifications. Under gap-surfacer's rules, every Slack message is previewed to the user and needs an explicit yes before it is sent.